Can a Java program send Claude a Messages request with no model named, or with no token limit? With the Anthropic Java SDK it can't. The SDK does have a way to force out a required parameter, `JsonMissing.of()` from `com.anthropic.core.JsonMissing`, but it works for only some of them. The two that a Messages request must keep under both sending methods are `model` and `maxTokens`: when one of them is missing, `create()` throws an exception, and so does `createStreaming()`. The streaming method additionally throws when `messages` is the omitted parameter.